**Logging prompts but not responses in Claude Code telemetry**

Out of the box, Claude Code's OpenTelemetry export logs neither what users type nor the text the assistant returns. Turning on prompt logging has a side effect: response text on `assistant_response` events follows the prompt setting whenever its own variable is unset. To record prompts while responses stay redacted, both variables are needed, with `OTEL_LOG_USER_PROMPTS` at `1` and `OTEL_LOG_ASSISTANT_RESPONSES` at `0`. Setting the latter to `1` logs response text.

```bash
export OTEL_LOG_ASSISTANT_RESPONSES=0
export OTEL_LOG_USER_PROMPTS=1
```